**Glossary for scripting customer-owned storage on Amazon S3**

**Enterprise Frontier Safeguards (EFS).** A beta offering that a customer uses under its agreement with Anthropic. Examples of such terms are the Internal use only terms, the Commercial Terms of Service, and the Service Specific Terms.

**Customer-owned storage.** The EFS feature that places a workspace's Sealed Safety Data in a bucket held in the customer's own cloud account.

**Admin API.** The programmatic route for registering an Amazon S3 bucket, checking it, and attaching it for customer-owned storage. It suits teams that want to script their setup or that manage many workspaces. It covers most steps, and the setup file is the piece that still has to be fetched from the Claude Console.

**External Storage.** The API's name for the record that Anthropic keeps of your bucket. The bucket is a resource in your cloud account, and the External Storage is a separate thing that refers to it.

**Connect storage dialog.** The Claude Console dialog with two jobs: it hands you the setup file, and it tests your setup.

**Setup file.** A file that is obtained in the Claude Console, including by teams that do the rest of the work through the Admin API.

**`org:admin` access token.** The credential for every Admin API request in this setup. Two conditions apply together: the token carries the `org:admin` scope, and the account that owns the token has the admin role. The token is short-lived, so a request that returns a 401 error is the signal to get a new one.